Gusto's `update_payroll` tool has two behaviors that the payroll-prep skill in Anthropic's small-business plugin warns Claude about. According to the skill, values replace rather than add, so "give Maria five more hours" means sending her new total, shown to the owner first as "40 → 45". Second, a payroll whose roster is not yet materialized takes one empty `update_payroll` call to populate it before the real call.